**Who is allowed to set up Sign in with Claude?**

*I'm on our company's Claude Console organization, but I'm not an admin. Our other team's organization is managed through a cloud provider. Can either of us do it?*

As things stand, neither can. Setting up Sign in with Claude, the beta feature that lets people sign in to your app with their Claude account, requires the Admin role in a Claude Console organization. You would need that role yourself, or an admin would have to do the setup.

Your other team faces a different limit: organizations managed through a cloud provider can't create an app. The OAuth app has to come from an organization that isn't managed that way.